**Q: Private equity plugin for Claude: what's it for?**

Deal sourcing and diligence. Anthropic built the private equity plugin for Cowork and introduced it in its "Cowork and plugins for finance" announcement. According to Anthropic, Claude can do four things with it: review large document sets, extract standardized financial data, model scenarios, and score opportunities against investment criteria. It is one of the plugins that support a specific finance function, in contrast to Anthropic's financial analysis plugin, which covers the baseline workflows that all finance analysts need. Users can find it in Anthropic's public finance plugin repository.